**Q: I assumed I could send `page=2` to the Claude Compliance API's user list, or decode the token and build my own. How is paging supposed to work?**

The `page` parameter is not a page number. On `GET /v1/compliance/organizations/{org_uuid}/users`, the optional `page` query parameter takes a pagination token, and you get that token from the `next_page` field of the previous response. Send it back unchanged to retrieve the next page of members.

```bash
curl -G https://api.anthropic.com/v1/compliance/organizations/$ORG_UUID/users \
    --data-urlencode "page=$NEXT_PAGE" \
    -H 'anthropic-version: 2026-10-21' \
    -H "Authorization: Bearer $ANTHROPIC_COMPLIANCE_API_KEY"
```

Here `$NEXT_PAGE` holds the earlier `next_page` value. Don't decode or construct tokens. The token is opaque, meaning that clients should not parse or interpret its contents, because the format may change without notice.